**Q: We've got one agent that has to soothe frustrated customers in the morning and tear apart pull requests in the afternoon, so to speak. My hunch is that two agents with different system prompts would behave more consistently. Is that sound?**

Your hunch matches Anthropic's guidance. Its January 23, 2026 article "Building multi-agent systems: When and how to use them" says that when a single agent must switch between conflicting behavioral modes, separate agents with tailored system prompts produce more consistent results. It calls this system prompt specialization.

Your case is close to one of the article's own examples: a customer support agent needs to be empathetic and patient, while a code review agent needs to be precise and critical. Its second contrast sets a compliance-checking agent, which needs rigid rule-following, against a brainstorming agent, which needs creative flexibility.